**Which Claude Opus model runs fast mode without an access request or beta header**

An organization in the Start, Build, or Scale usage tier of the Claude API has a default fast mode rate limit for one model that needs neither an access request nor a beta header. That model is Claude Opus 5.5, whose fast mode has been out of research preview since October 15, 2026. Older code that sends `fast-mode-2026-02-01` to Claude Opus 5.5 does not have to be changed, because the header is still accepted. New code for this model can leave the header out.